**Questions about cleaning up after MCP tunnel setup in Claude Enterprise**

The setup token lets its holder add or revoke a certificate authority (CA) on an MCP tunnel. These answers cover what cleanup does and doesn't accomplish.

*I deleted the Kubernetes Secret. Is the token dead?*
No. On Helm, `kubectl -n mcp-tunnel delete secret tunnel-setup` removes the stored copy only (substitute your install's name if it differs from `mcp-tunnel`). Revocation is an Owner's action, done under **Setup tokens** on the tunnel's page.

*Does Docker Compose have an equivalent deletion step?*
Docker Compose installs skip the Secret and its command. The token still needs to be revoked.

*Should I remove `certificates.setupTokenSecret` once the Secret is gone?*
Keep it. Upgrades and syncs that come later succeed without the Secret, so that install's value stays in place.

*Which installs belong in the CA fingerprint check?*
All of the tunnel's installs belong in it, including stopped ones and those sharing a cluster or host. Helm installs are addressed by their own name and cluster context, and Docker Compose installs by their own deployment directory. A host that was added uses the CA of its first host.

*The tunnel's page lists a CA that nobody can explain. What now?*
Work with an Owner on revoking the unused certificate, a procedure that begins by ruling out an old CA still served by an install. A CA that is unexplained after that check calls for the compromised tunnel response as well, and the Owner's revocation of the CA doesn't remove that need.